Write, Edit and NotebookEdit are the file-writing tools that Claude Code's privacy mod checks. For each, the mod tests what is being written and ignores the path. The test looks for the signed-in account's email address together with a word that declares who is calling, such as `User-Agent`. An Edit has an extra condition: it is refused only when `new_string` meets the test and `old_string` doesn't, since carrying over a line the file already holds adds nothing.